A game programmer at a small studio has been asked to let players join a live video meeting from inside a 3D scene. Part of her team writes C++, the designers work in Blueprint, and nobody is sure how the wrapper calls line up with the underlying SDK.

Her problem is the subject of `zoom-meeting-sdk-unreal`, a skill in the partner-built Zoom plugin for Claude, found in Anthropic's knowledge-work-plugins repository on GitHub. The skill covers the Zoom Meeting SDK for Unreal Engine and describes itself as being for "Unreal projects that embed Zoom meetings with C++ and Blueprint wrappers, including wrapper-to-SDK mapping concerns." Both halves of her team and the mapping question therefore fall within its scope. Its file is `partner-built/zoom-plugin/skills/meeting-sdk/unreal/SKILL.md`, and she gets it by installing the Zoom plugin directory as a local Claude plugin.